Each evening, a logistics engineer's pipeline runs four AI agents one after another over the day's shipment records, and the whole chain finishes too late. None of the four uses another's output. Anthropic's "Building Effective AI Agents" guide describes an alternative in which all the agents work in parallel instead of sequentially. According to the guide, this reduces overall runtime and gives comprehensive coverage of the problem space, since every agent examines the problem from its own angle at the same time. Each agent can also independently produce results within the workload, for example by invoking tools or by updating different data stores. In his case, one agent might call a routing tool while another writes its findings to a separate database, and neither waits for the other to finish.